Two sources can provide the agent behind a thread in a Claude Managed Agents workflow run. The workflow, which the session's agent writes when dynamic workflows are on, may define an agent of its own, or it may use one that the developer named in advance. Those names go in `workflows.predefined_agents`. A developer who supplies no such list leaves the workflow to define every agent it runs. Creating the session threads is the server's job, and it does so as the workflow comes to need them. Managed Agents is a beta feature.